A manager of a small data science team keeps a list of the places where her analysts spend their week: interactive sessions, batch runs, published models, tracked experiments, and a few large cluster computations. All of it happens on Domino, and she wonders whether Claude has anything built for that platform.

The Claude marketplace lists a plugin named Domino Data Lab at claude.com/marketplace/plugins/dominodatalab. Its listing describes it as "Full Domino Data Lab platform support" for data science teams and names seven areas: workspaces, jobs, model deployment, experiment tracking, GenAI tracing, Spark/Ray/Dask, and app deployment. Because one plugin spans those areas, it matches most of her list. To get it, she opens the listing page and selects "Add to Claude", which opens in a new tab.